**What's the `if` doing on that `case` line?**

*Reading inherited Python code for a Claude Managed Agents custom-tool stream, I found this. Can I simplify it by dropping the condition?*

```python
case "session.status_idle" if event.stop_reason.type != "requires_action":
    break
```

Keep it. The `if` is a guard, so the case matches only when the event is `session.status_idle` and its stop reason is something other than `requires_action`. That stop reason means the session is waiting on your client. An idle event that carries it doesn't match the case, `break` isn't reached, and the loop goes on reading the stream.

Without the guard, you would exit while the session still expects an answer from you. Also note that a stream can fail or end with no error before the turn is over, so reconnect until you read the status that ends the turn.